**How to get real latency numbers from a Claude API application without new API spend**

1. **Look for existing timing records.** Check whether the application already stores per-call timestamps and the `usage` objects returned with Claude API responses. These logs describe calls that were already paid for, so analyzing them adds nothing to the bill.

2. **Roll the calls up per task.** A task is one completed piece of work, such as answering one user question, and an agent may make many calls to finish it. Group the timestamps and `usage` data by task so that the numbers reflect the wait for a finished result.

3. **Split the records by kind of traffic.** If the same codebase serves a live chat endpoint and also runs a nightly job, treat them as two workloads. Give each its own profile, its own ranking of candidate changes and its own report, since a number blended across both is misleading. An application with a single kind of traffic can skip this step.

4. **Put any new timing code in the right place.** When the logs lack what you need, add the instrumentation to the runner of the project's eval, the harness that executes the test tasks used to check answer quality. Where the application has no logging of its own, put the timing code behind a flag.

5. **Match the analysis to the complaint.** If users describe occasional very slow tasks, study those tasks first and work out why they are slow. The typical wait and the slow tail react to different levers, meaning different kinds of change, so a fix chosen from typical tasks can miss the outliers.